The `skill_version_` prefix marks Agent Skill version IDs captured while using the Claude Skills API's `skills-2025-10-02` beta. Those IDs are accepted as input after you stop sending the beta header. In requests without the header, a URL identifies a version by its version ID, written `skver_...`, whereas the beta identifies a version in URLs by an epoch-microsecond string.